**Checking an answer against its evidence without a second lookup**

A reviewer comparing a generated claim with the text that supports it doesn't have to query the knowledge base again. When a Claude Messages API response cites a `search_result` block you provided, the citation already contains the complete wording of the cited text block, or of several blocks concatenated if the range covers more than one. Slicing your own `content` array from `start_block_index` up to, but excluding, `end_block_index` and joining the pieces gives the same text. In the `search_result_location` citation, that string is `cited_text`.